# Code review: four tool definitions for the beta Messages endpoint

A pull request adds these Claude API tool definitions for the beta Messages endpoint (POST `/v1/messages`):

```json
[
  {"type": "computer_20241022", "name": "computer",
   "display_width_px": 0, "display_height_px": 768},
  {"type": "computer_20250124", "name": "computer"},
  {"type": "memory_20250818", "name": "notes"},
  {"type": "text_editor_20241022", "name": "text_editor",
   "allowed_callers": ["code_execution_20250522"]}
]
```

**First object.** The `type` and `name` are right for computer use version `computer_20241022`, and both display fields are present as required. The width is wrong, because each pixel dimension has a minimum of 1.

**Second object.** Version `computer_20250124` also requires `display_width_px` and `display_height_px`. Only `display_number` may be skipped or null. Both versions are named `computer`, and the author needs just one, so the fix keeps the newer version.

**Third object.** The memory tool's name is not a free choice. With `type: "memory_20250818"` the name is `"memory"`, which is how the model calls the tool and what `tool_use` blocks carry.

**Fourth object.** Two things need fixing. The name for `text_editor_20241022` is `"str_replace_editor"`, and any code that matches `tool_use` blocks by name must look for that string. Also, `allowed_callers` accepts only `"direct"`, `"code_execution_20250825"`, `"code_execution_20260120"` and `"code_execution_20260521"`. A code execution tool version `code_execution_20250522` exists, but it is not among those values. The array is optional on all four definitions shown.

Corrected version:

```json
[
  {"type": "computer_20250124", "name": "computer",
   "display_width_px": 1024, "display_height_px": 768},
  {"type": "memory_20250818", "name": "memory"},
  {"type": "text_editor_20241022", "name": "str_replace_editor",
   "allowed_callers": ["direct"]}
]
```